**Limiting Anthropic's crawling without blocking it**

A site owner may want less crawling activity from an Anthropic bot while still letting the bot access the site. Two lines in the site's robots.txt file express this, shown here for Anthropic's ClaudeBot crawler:

```
User-agent: ClaudeBot
Crawl-delay: 1
```

The first line identifies the bot, and the second sets the limit. That second directive is Crawl-delay, which is not a standard part of robots.txt but is an extension that Anthropic supports.